Data can be lost when an organization shuts down its own Google Cloud bucket for Sealed Safety Data in the wrong sequence. Removing Anthropic's grants comes last, after pipelines have stopped applying the Terraform setup file and the Anthropic account team has given its confirmation. Ahead of that comes a check, with test requests and bucket listings, that new objects have stopped arriving. The very first move is getting all workspaces off the bucket. That sequence is how you stop using customer-owned storage, a feature of the Enterprise Frontier Safeguards (EFS) beta.